**Why would domestic workers need special help negotiating? Don't labor laws already cover them?**

Partly, and only more recently. Anthropic's case study of the National Domestic Workers Alliance explains that for decades domestic work fell outside many basic labor protections that most workers take for granted, including minimum wage and social security. Some of that has since changed. Enforcement, however, still rests on each individual worker, and so does any negotiation for more than the legal minimum. The workplace itself makes this harder, because a domestic worker is usually the only worker there. She has no HR department, no manager to escalate a problem to, and no coworkers with whom to compare notes.